# Questions and answers: why the version of a Claude Code self-hosted runner matters

Self-hosted environments, in public beta on Team and Enterprise plans, run Claude Code cloud sessions on runners that you deploy and upgrade yourself. Several behaviors depend on the version in use.

**Can an old version block a model?**
Yes. When runners start sessions with a Claude Code version older than the session's model requires, turns in claude.ai/code fail with `This model needs a newer version of Claude Code`. The message asks for a version. Move the runners to that version or a later one, and have developers select another model until then.

**What changed for 401 errors in v2.1.274?**
Earlier runners stopped retrying a failed fetch of `CLAUDE_CODE_OAUTH_TOKEN`, the session's short-lived token, after a few attempts. They waited for the next scheduled fetch, and every turn failed with a 401 until it came. A current runner fetches a new token whenever a turn ends with a 401 or 403 from the Anthropic API, although it doesn't rerun that turn. After a failed fetch it logs `inference_token refresh failed` with the retry time and keeps trying for the life of the session.

**What changed for repeated HTTP `429` answers in v2.1.311?**
Before that version, the session start failed when the git host kept answering `429` or a wrapper installed as `git` kept exiting `75`. Now a runner with no `checkout` hook can log `could not read context source` and skip the repository. This applies only to a repository that the session just reads from and that isn't first among its repositories.

**Which version lets me check for severed stdin in the log?**
Searching for `WARNING:` lines containing `NOT delivered` or `reports that its stdin has closed` requires v2.1.352 or later on both the runner and the session.